**I assumed effort only comes with adaptive thinking, so a model that needs a thinking budget can't have it. True?**

Claude Opus 4.5 disproves it. That model has no adaptive thinking, only extended thinking with a fixed `budget_tokens`, and it still supports effort, which works together with the budget.

Claude Haiku 4.5 is the one that fits your assumption: it has extended thinking, but neither adaptive thinking nor effort. The other three models are Claude Mythos Preview, Claude Opus 4.6, and Claude Sonnet 4.6. All three support effort, and they offer both thinking types, with extended thinking deprecated on the two 4.6 models. If your code serves both 4.5 models, set effort for Opus 4.5 only.